A management trainee is summarizing how large organizations set rules for AI. She understands the parts about permissions and review, but wants to know which part deals with outside laws and regulators.

That part is compliance protocols, in the AI governance framework described by Anthropic's Enterprise AI Transformation Guide. Compliance protocols ensure that AI use meets regulatory requirements across all relevant jurisdictions. The guide marks the range with examples, running from GDPR in Europe to industry-specific regulations in healthcare and financial services. The scope therefore takes in both regional rules and rules tied to an industry. Compliance protocols are one of four critical components, with access controls, usage guidelines and quality standards. The guide also says an AI steering committee should include legal or compliance leaders who can establish governance frameworks.